**How do I write a new detector for the fraud-detection skill in anthropics/healthcare?**

You add one file. In the fraud-detection skill of the healthcare plugin in Anthropic's anthropics/healthcare GitHub repository, a detector is a check that runs over claims looking for a billing scheme, and each one lives in a file named `scripts/dNN-<slug>.js`. The file exports an object called `detector` with this shape:

```
detector = {id, tier, scheme, label, cat, needsJudgment, link?, run(claims, ctx)}
```

The question mark marks `link` as optional. The other members are `id`, `tier`, `scheme`, `label`, `cat`, `needsJudgment` and the `run` function, which takes two arguments, `claims` and `ctx`. Once the file is in `scripts/`, the skill's `registry.js` discovers it automatically.